While filling in environment variables for a quarry's truck-dispatch agent, a developer pastes the same secret into both the laptop used for setup and the worker machine on site.

Wrapping an internal Model Context Protocol (MCP) server as custom tools in Claude Managed Agents (beta) takes two Python scripts with different credentials. The declaration script, which creates the agent, authenticates with the Claude API key in `ANTHROPIC_API_KEY`. Run it wherever you create agents, not on the worker host:

```python
client = AsyncAnthropic()
```

The self-hosted worker, which serves the tool calls, uses the environment key instead:

```python
environment_key = os.environ["ANTHROPIC_ENVIRONMENT_KEY"]
client = AsyncAnthropic(auth_token=environment_key)
```

The environment key authorizes posting custom tool results, so the on-site machine needs no Claude API key and the pasted copy can be removed.